An organization owner who tries to change Claude Tag's instructions in claude.ai can be refused just like any other person. Slack applies the same treatment to covered manual changes. This happens while Claude Tag read-only mode is on, since the mode blocks the kinds of change it covers for all people, owners included. It serves Claude Enterprise organizations that set values through the beta Claude Tag API.